# AWS, Google Cloud, and Azure Compared: How Linking to Anthropic Differs

Organizations that use Claude through AWS, Google Cloud, or Microsoft Azure, and want an Anthropic program to apply there, use a linked cloud account: an account, project, or subscription that they have proved they administer. Several details depend on the cloud.

| | AWS | Google Cloud | Azure |
| --- | --- | --- | --- |
| What is linked | AWS account | Project | Subscription |
| Link when sending user profile IDs from | Amazon Bedrock | Claude Models on Google Cloud (Google managed) | See the Foundry case below |
| **Refresh** button | Yes, if linked with "Link a cloud account" | Yes, if linked with "Link a cloud account" | No |

## Cases that take another route

Two situations are linked differently.

* **Your customers on Foundry.** If your own customers use Claude through your product on Claude in Microsoft Foundry, leave the Azure subscription alone. Your Anthropic account team links your Foundry organization.
* **EFS or ZDR on Bedrock.** To get Enterprise Frontier Safeguards (EFS) or zero data retention (ZDR) on Amazon Bedrock, start the link from AWS.

## Reading the Refresh row

A refresh verifies an account again and links its new Claude Platform organization to yours. To find the button, open the account on the **Linked accounts** page of the Verification Portal, where organizations request Anthropic's programs. The method of linking counts as much as the cloud does: an AWS account or Google Cloud project has the button only when it was linked with the steps in "Link a cloud account". You can't undo the organization link that a refresh creates.